`actor`, `type`, `id`, `created_at`, `organization_id` and `organization_uuid` appear in the schema of every Google Drive integration and group activity object that the Claude Compliance API returns from `GET /v1/compliance/activities`. Among these six, only `actor` is required, and it takes one of several forms, including `APIActor`, `UserActor` and `UnauthenticatedUserActor`. The optional `type` defaults to the activity's name, such as `group_created`. The strings `id` and `created_at` are optional, while `organization_id` and `organization_uuid` are optional and may also be null.